**Q: Three of us want Claude's help on one small task in Slack. Do we really have to create a channel just for that?**

No. Claude Tag works in a Slack group DM, which is a direct message among several people. The condition is that Claude has been added to that group DM. Include Claude as one of the people when you start the conversation, mention `@Claude` with your request, and the three of you can share the task without a new channel.

A group DM does differ from a channel in some ways. For example, it has no Configure page, so you can't give it its own instructions or connections. Your admin's choice of who can use Claude applies in group DMs too.